At a publishing house, editors keep emailing the managing editor links to their homemade Claude plugins, asking, "Is this okay to give everyone?" She tracks the answers in a spreadsheet and would like Claude to hold each one until somebody says yes.

On Claude Team and Enterprise plans, setting **Publishing** to **Requires review** builds that gate in. Members still select **Publish to org** on their plugin's page, but doing so submits the plugin for review. Nothing reaches other members until a reviewer approves the request.

An Owner or Primary Owner turns this on under **Policy** in **Organization settings**; on Enterprise, a member whose custom role includes managing the organization's libraries can do it as well. Submissions then wait under **Requests** in **Organization settings**. Because **Publishing** covers skills and plugins together, skills that editors publish follow the same rule.